**Q: I wrote a Claude Code mod that fills in the prompt box for me, and now I get an error about "dispatches in a row for fills". What limit did I hit?**

You went past the number of consecutive times that mods may fill the prompt box. The error text contains `dispatches in a row for fills by <mods>`, and the `<mods>` part lists the mods responsible. To clear it, change those named mods so that they fill the prompt box at most eight times in a row. Eight consecutive fills is within the limit. If the message names more than one mod, review each of them, because the fix applies to all the mods listed.